When the belt printer at a T-shirt shop goes down, the order chat should stop promising same-day pickup. The app, which calls Claude Haiku 5.5 through the Messages API, inserts a `role: "system"` note the moment the alarm fires, then adds the customer's next line. The result is a 400 error.

```text
user, assistant (plain reply), system, user   -> 400
user, assistant (plain reply), user, system   -> valid
```

A mid-conversation system message that carries content has to directly follow either a `user` turn (one holding `tool_result` blocks counts) or an `assistant` turn that ends in a server tool result. It must also precede an `assistant` turn or end the array, and it cannot split a `tool_use` block from its `tool_result`. The failing order breaks two rules: it follows an ordinary reply and precedes a `user` turn. Holding the note until the customer writes fixes both.